`user.define_outcome` is one of the event types that a Claude Managed Agents session accepts in `initial_events`, the array of events sent as part of the create request. Passing one such event, including its required `rubric`, starts an outcome-driven session in a single call. The two-step alternative, creating the session and afterward sending the outcome event, becomes unnecessary.